`.proxied` is the authentication mode in Claude for Foundation Models (a Swift package, in beta, for Apple's Foundation Models framework on the OS 27 betas) that sends requests through your own backend. The relay at `baseURL` adds the credential server-side, so the app ships no key. Whatever you pass as `headers` is sent on every request, which lets the proxy authorize the caller. When the proxy needs no headers, pass `[:]`.

```swift
ClaudeLanguageModel(
  name: .sonnet5,
  auth: .proxied(headers: ["X-App-Token": "..."]),
  baseURL: URL(string: "https://api.yourapp.com/claude")!
)
```